Market analyst Wen has an agent that gathers competitor data, then analyzes it, then drafts a report. Her data queries are costly to rerun, so she worries about wiping the history too often, but leaving it untouched lets it swell.

A medium threshold for SDK-based context compaction matches this shape of work. With compaction, `tool_runner` in the Anthropic Python SDK (0.74.1 or later) replaces the history, tool results included, with a summary once token usage passes `context_token_threshold`. According to the Claude Cookbook of November 24, 2025, thresholds of 50k-100k tokens suit multi-phase workflows with fewer, larger natural checkpoints, as well as workflows with expensive tool calls. They balance retaining context against managing it.

```python
compaction_control={
    "enabled": True,
    "context_token_threshold": 75000,
}
```

Wen should try several values in that range. If her agent uses Opus 4.6, server-side compaction is recommended instead.